**For a trial rollout of memory on self-hosted Claude Managed Agents, I want slightly fresher syncing (10 seconds) and a dry run for deletes. What do I pass?**

Set both options on `EnvironmentWorker`, the SDK worker that runs your sandbox's tools. Ten seconds sits between the 5 s minimum and the 15 s default, and `"log_only"` records would-be deletes without removing anything from the store.

Python (seconds):

```python
EnvironmentWorker(client, environment_id=..., environment_key=..., workdir="/workspace",
                  memory_sync_interval=10, memory_sync_deletions="log_only")
```

TypeScript (milliseconds):

```ts
new EnvironmentWorker({ client, environmentId, environmentKey, workdir: "/workspace",
  memorySyncIntervalMs: 10_000, memorySyncDeletions: "log_only" })
```

In Go, add these two fields to `environments.EnvironmentWorkerOptions`:

```go
MemorySyncInterval:  10 * time.Second,
MemorySyncDeletions: environments.MemorySyncDeletionsLogOnly,
```

Uploads and downloads still happen in this mode. Expect more memory-store requests than at the default interval.